# Claude Tag as a First Responder in an On-Call Channel

When an alert pages an on-call engineer, the work begins with two questions: is the alert real, and what changed? Answering them means reading dashboards, logs and recent deploys before making any decision, sometimes from a phone at night. Claude Tag, which a team uses by adding @Claude to a channel, can take on this first job. It investigates the paging alert and then posts in the alert's thread what broke, why it broke and a proposed fix.

The arrangement needs Claude Tag added to the on-call channel, with three kinds of tools connected: monitoring, paging and the code host.

No teammate has to summon Claude for each incident, provided two things are in place. The alert integration, which posts alerts into the channel, includes @Claude in each alert. Proactive replies, the setting labeled Respond automatically, are turned on. Under those conditions Claude picks up every paging alert that tags it and replies without a person tagging it.

The alert's thread is where the team and Claude work together. Any member of the team can reply there to answer Claude, correct its diagnosis or steer the investigation in another direction.

Approving a rollback is handled more narrowly than steering. In this workflow Claude waits until the on-call engineer approves the rollback in the alert's thread. Only then does it run the rollback step from the runbook, the team's written incident procedure, through the channel's deploy connection. It follows up by confirming the recovery. Whether Claude can run that step itself depends on the access and permissions that the admin has given it in the channel.